**How sandboxes boot and run commands in the Archil EDGAR demo**

Roughly 30 seconds of each sandbox's boot in the Archil EDGAR demo from anthropics/claude-quickstarts goes to installing the `ant` and `archil` CLIs on a stock `python:3.13` image. Archil publishes its client through an install script, pinned here by `ARCHIL_CLIENT_VERSION`. For production the README recommends vendoring the binary. Commands then run over the sandbox's process API, a websocket that returns stdout and stderr as they are produced, with a reattach after a dropped connection. Creating a sandbox, running a command to completion, and stopping and deleting it are three helpers built on the Archil Python SDK in `sandboxes.py`.